Lena, a research engineer, has a tool server that she starts from the command line as a Python module. She needs to tell her agent how to reach it and is unsure what shape that description takes.

In the `agents` project of anthropics/claude-quickstarts, the `Agent` class accepts an `mcp_servers` list, and each entry is a dictionary describing one MCP server. The README's example configures a stdio server:

```python
mcp_servers=[
    {
        "type": "stdio",
        "command": "python",
        "args": ["-m", "mcp_server"],
    },
]
```

The dictionary has three keys. `"type"` is set to `"stdio"`, `"command"` names the program, `"python"`, and `"args"` is a list of its arguments, `["-m", "mcp_server"]`. Lena passes this list as the `mcp_servers` argument when she constructs her `Agent`, with one such dictionary for her server.